**Q: Tried to sign out of Claude Code and got `Couldn't finish logging out.` How do I finish the job by hand?**

There are up to two things to do. Start with the credentials file: delete it or empty it, following what the Claude Code message tells you. Then check whether the message includes a link. If it does, use that link to revoke your login. The revoke step applies only when a link is given, while the credentials file step applies whenever `Couldn't finish logging out.` appears.